Two header rules apply when compiling against the Zoom Meeting SDK for Windows, according to the Zoom plugin in Anthropic's knowledge-work-plugins repository. The header `meeting_participants_ctrl_interface.h` comes after `meeting_audio_interface.h`, and work with raw video data calls for `zoom_sdk_raw_data_def.h`. The plugin's checklist raises both rules for builds that stop with symptoms like an undefined `YUVRawDataI420` type or the error `C3646: 'GetAudioJoinType': unknown override specifier`.